A developer advocate is improving the help text of a function in the Anthropic SDK for Python. The fuller explanation lives in one of the repository's Markdown guides, so she drafts a sentence telling readers to look at that file and gives only its name.

The CLAUDE.md guide of the anthropic-sdk-python repository rules this out under the heading "Link, don't name a file." A docstring, the documentation string attached to a function, class or attribute, points users at a docs page or at a file's GitHub URL. It does not point them at a bare repository file name such as `tools.md`.

She has two ways to fix the sentence: link to the relevant docs page, or link to the file's address on GitHub. Since the same guide has docstrings written in Markdown, either link takes the form `[text](url)`.